**Given Anthropic's rules against intermediating credentials, can we still bake our company's API key into the machine image our engineers use for Claude Code?**

Yes. The credential restrictions don't limit how a customer provisions and manages its own API keys or its own third-party inference provider credentials. Configuring a key in a development environment, a secrets manager, or a machine image for your own authorized users is allowed. Two conditions apply. The resulting usage must be billed to the key owner under their agreement with Anthropic, or with the applicable provider. And the usage must not be resold or intermediated, meaning you can't use the arrangement to supply Claude usage on behalf of the end users of a product you offer.